`/analyze-swap-curve`, from the LSEG Financial Analytics Plugin in anthropics/financial-services, takes three inputs, of which only the currency is required. Example currencies are EUR, USD, GBP, CHF and JPY. The reference rate index is optional, with ESTR, SOFR, SONIA and TONA as examples. The valuation date is optional too and defaults to today. The command's argument hint shows the currency in angle brackets and the index in square brackets:

```
argument-hint: "<currency e.g. EUR> [index e.g. ESTR]"
```